Connector calls in a Claude Compliance API local session transcript don't include connector text that was kept in a file. For these sessions, which run on users' machines in Claude Enterprise organizations, the call's `input` holds only a reference to the file. When a result was saved to a file, the transcript shows just two things about it: the file's path and a short preview.